**Q: We authenticate to the Claude API with access tokens instead of API keys. Can a response tell me which workspace the call landed in?**

Yes, read the `anthropic-workspace-id` response header, which was added to the Claude API on August 11, 2026. It carries the ID of the workspace that the request's credential resolved to, and it works the same for an access token as for an API key. The value starts with `wrkspc_`:

```
anthropic-workspace-id: wrkspc_...
```

Your organization's default workspace is included, so a credential that resolves to the default workspace also produces that workspace's ID in the header.